**Putting files into a web page's file input with the Claude browser toolset**

Attaching one or more files to a file-input element through the Claude Messages API's browser toolset takes two pieces of information. First, the element has to be identified by an element reference, which is the only accepted kind of target. Second, the files have to be named through `paths`, `document_ids` or both, since at least one of the two is required. These values make up a `BrowserFileUploadInput`, which is the `input` of the tool use block called `BrowserFileUploadToolUseBlock`.

```
BrowserFileUploadToolUseBlock
  input: BrowserFileUploadInput
  name: "file_upload"
  toolset_name: "browser"
```